One copy of a 70 GB SEC EDGAR data set can serve many analyst sessions of Claude Managed Agents in parallel when it is mounted as a shared disk. All sandboxes read from that disk, and each writes to a `reports/<session>/` directory that it checks out for itself. The sandboxes are Archil persistent sandboxes, microVMs made with the Archil Python SDK, and the host drives them with the `ant` CLI poller and a Python `on-work.py`. Anthropic's claude-quickstarts repository has this as the `archil/` self-hosted demo.